**Making an extra results page match the report**

A custom results page for a `claude-api` skill hillclimb should show the same averages as the standard report. Agreement comes from copying the order of averaging: collapse each case's repetitions to one value using only the reps with an ok status, then average those per-case values across the cases. That two-step calculation is the one the report builder applies when it generates `report.html`.